`CLAUDE.md`, the contributor guide of the anthropic-sdk-typescript repository, requires that "Error text is actionable." In the guide's terms, an actionable message names three things: the option, where its value came from, and the fix. Each failed check has its own message, and that message contains the actual value. There is one exception: the value is left out when it is a secret. The rule is among those that every client library shares.